**Remembering a client's abilities goes wrong**

To save a lookup, Dana cached a flag in her Model Context Protocol (MCP) server: once a caller had said it could poll for deferred results, the server treated every later call from it the same way. Then a call arrived without that declaration, her server returned a handle anyway, and the caller broke.

The MCP Tasks extension, specified in SEP-2663 (created 2026-04-27), forbids this. A server MUST NOT return `CreateTaskResult`, the pollable task handle, to a client that did not include the `io.modelcontextprotocol/tasks` capability on that request, regardless of prior declarations.

Dana drops the cache. For each `tools/call`, her code reads `params._meta["io.modelcontextprotocol/clientCapabilities"]` and looks under `extensions` for that key before creating a task. SEP-2663 is kept as a historical record, and the current MCP specification is authoritative.